**How to open a founder interview the way launch-your-agent prescribes**

The launch-your-agent skill for Claude Code builds agents on Claude Managed Agents from an interview of eight question clusters. It tells Claude to run them iteratively and never as a form. These are its instructions for the opening.

1. **Start light.** Offer a couple of warm sentences and 2–3 archetype examples, then ask Q1: "Tell me about yourself and what you'd like to build." Leave out any boundaries block or process talk.
2. **Let the founder keep talking.** Ask one open follow-up before reshaping anything or showing option menus.
3. **Listen for two things.** The job should contain real judgment-and-tool work, and the founder should be able to supply its inputs. Recurrence is not required; it only settles the cadence question in Q5.
4. **Map the answer.** Q1 yields the agent's `name`, the core of its `system` prompt, and an archetype: ops chore, research-analyst, product probe or customer-facing worker.
5. **Skip what is answered.** A founder's story usually covers 2–4 clusters at once. For questions with enumerable answers, use AskUserQuestion with concrete options, and ask at most one open-ended question per turn.
6. **Be honest about hard limits.** Live phone calls and sub-second real-time reaction are things agents can't do, so say that and reshape to the nearest workable version. Do not undersell what is possible, such as a UI on top of the agent.
7. **Treat write-actions as a choice.** The skill recommends, without making it a rule, that the first version only read, analyze and draft. A founder who explicitly wants sending, posting or ordering in v0 hears the recommendation and its reason, then gets the action wired behind `always_ask` or as a sandbox/paper variant.
8. **Trim pipelines.** Record a multi-job pipeline in full, build stage one that day, and put the rest in Next directions.